An apprentice drafter watches a senior colleague thicken the wall of a plastic enclosure and sees the rounded edges and stiffening ribs update without being touched. He asks how one edit moved so much.

The enclosure is a parametric CAD model, which is a model built from dimensions that other geometry depends on. The design-space-explore skill in Anthropic's Claude for Manufacturing plugin explains the idea with a parameter named `wall_thickness`. When it changes from 3mm to 4mm, every feature defined relative to it regenerates automatically, including fillets, ribs and mounting bosses. A parameter that works this way is said to be driving the geometry.

The skill relies on this behavior to produce design variants, so it tells Claude to test, before generation starts, whether each parameter that an engineer names really does drive dependent geometry.